**Everyone in the channel can read what Claude posts**

Ask Claude in a Slack channel to find a free 30-minute slot on your calendar, and the answer it posts to the thread is visible to all the people in that channel. Drawing on your own tools doesn't change who can read the reply; it's as visible as the rest of Claude's channel work. This is how Claude Tag (Claude in Slack) handles results from personal connectors, the tools you added to your claude.ai account. Use judgment about what you bring into a shared channel.